**Test model discovery in Claude Desktop on third-party (3P)**

**Test model discovery** is a control in the in-app configuration window of Claude Desktop on third-party (3P). In version 20.10192.0 or later, it lets an administrator fill `inferenceModels`, the picker's model list, without typing model IDs, provided the provider and credential kind support model discovery. After clicking it, the administrator adds the models that the test found from the **Choose a model** menu under the model list. The test doesn't exist for Microsoft Foundry. Foundry deployments that have names of their own need those names entered.